**For a design review, I need to name the systems involved in linking a customer with Claude's Linked billing and say what we hold at the end. Short version?**

There are three participants: the customer's browser, your back end, and `auth.claude.com`. Linked billing belongs to the Claude Platform OAuth beta, so endpoints and behavior can change.

The browser carries the click and the redirects, and it's where the person signs in, selects an organization, and approves at `auth.claude.com`. Your back end starts the approval with a pushed authorization request. After approval, the browser delivers a code to your back end, which checks the `state` and `iss` values and sends the code to `auth.claude.com` in the code exchange. The response contains the connection ID and the OAuth tokens, and your back end stores both.